**When reviewing task design in a Claude API eval, is it enough to go case by case and confirm that the answers are right?**

That covers only part of it. Task design works at two levels. For an individual case, check what is being asked and what counts as correct. For the set as a whole, check whether it can distinguish between the systems being compared, such as two prompts, two models or two configurations. Case-by-case review answers the first question but not the second, so after reading individual cases, step back and ask whether this collection can separate the candidates you are evaluating.